Priya, a hospital logistics coordinator, has spent an hour giving Claude background on a plan to change how supplies reach the wards. She now has a pile of context and no document, and she wonders how it becomes one.

The doc-coauthoring skill in Anthropic's anthropics/skills GitHub repository covers this in its second stage. A skill is a folder of instructions that Claude loads for a specialized task, and this one runs three stages: Context Gathering, Refinement & Structure, and Reader Testing. Stage 2, "Refinement & Structure", has the goal of building the document section by section through brainstorming, curation and iterative refinement.

For Priya, the skill tells Claude to explain that her plan will be written one part at a time. Claude is to brainstorm options, let her choose which to keep, remove or combine, draft that part, and then refine it through surgical edits.